**Log `anthropic-beta` alongside the body**

The `anthropic-beta` header belongs in the logs whenever a fallback credit retry is rejected for not matching the refused request. Record the header and the body of the refused request, record both for the retry, and compare the pairs. A beta sent on only one of the two requests can fail the match with the same message as a body difference. Differences in key order or whitespace can be ignored. Fallback credit is a Claude Platform beta, enabled by `fallback-credit-2026-07-01`, whose retries carry a credit token from the refusal.